# How to Import an Existing `anthropic_federation_rule_workspace`

When a federation rule is already enabled for a workspace, the Anthropic Terraform provider can import that pairing as an `anthropic_federation_rule_workspace`, the resource whose job is to enable a rule for one specific workspace. The provider is public beta software, and `anthropics/anthropic` is its only official source address.

**Step 1: Collect two IDs.** The import needs the ID of the federation rule and the tagged ID of the workspace. These correspond to the resource's two required String arguments, `federation_rule_id` and `workspace_id`.

**Step 2: Build the composite ID.** Join the two values with a slash, placing the federation rule ID first and the workspace ID second.

**Step 3: Run the command.** Pass the resource address and the composite ID to `terraform import`:

```shell
terraform import anthropic_federation_rule_workspace.example_federation_rule_workspace '<federation_rule_id>/<workspace_id>'
```

Substitute the real IDs for the two placeholders in angle brackets. In this command, `example_federation_rule_workspace` is the resource's name in the configuration.

**Step 4: Check the arguments in the configuration.** Neither `federation_rule_id` nor `workspace_id` supports an in-place update. A change to either value makes Terraform destroy the resource and re-create it, so the values in the resource block should be the same ones used in the import ID.

**Step 5: Leave the read-only attributes unset.** Beyond the two arguments, the schema lists `created_at`, `created_by_actor_id`, `id` and `workspace_name`. Each of these is a read-only String and is not written in the resource block.